"Building always-on agents," a Claude Platform guide written by William Hu, explains where the always-on feeling of such an agent comes from. Each run is brief: the agent receives an event, completes its task and saves information about what happened. The cycle of runs, however, keeps going indefinitely, and Hu writes that this is "what makes the agent feel like it's always on."